**Empty thinking blocks skew the silent-step count**

A Python loop that tracks how long a Claude agent has been quiet can test each `thinking` block for text:

```python
if block.type == "thinking" and block.thinking:
    spoke = True
```

The test only means something when progress updates can carry text. If every block arrives empty, it never passes and the tally of silent steps is wrong. Empty blocks are what the thinking setting `display: "omitted"` returns. The setting this kind of counter needs on the Claude API is `display: "updates"`, a beta enabled by `thinking-display-updates-2026-08-18`.